**`deny`, `ask`, and `CLAUDE_CODE_DISABLE_WEB_FETCH` in Claude Code**

`CLAUDE_CODE_DISABLE_WEB_FETCH` set to `1` turns off WebFetch, Claude Code's web-page tool, and adding plain `WebFetch` to the `deny` permission rules does the same. For control over individual sites, a rule such as `WebFetch(domain:example.com)` blocks that domain when placed in `deny` and forces a prompt when placed in `ask`. These measures govern WebFetch only. If Bash is allowed, Claude can still reach any URL outside the sandbox by running `curl`, `wget`, or other tools.